A laundromat chain's app should let customers ask an agent which dryers are free. The developer already has code that reads machine status, but she can't picture how the agent's request reaches that code or how the answer travels back.

In Claude Managed Agents (beta), this is a custom tool: a tool that your own code executes. The exchange takes two events. First the agent emits `agent.custom_tool_use`, and then it waits. Her code checks the dryers and replies with a matching `user.custom_tool_result`, the event the agent has been waiting for.

If she uses a self-hosted sandbox, the worker running there can be the code that answers. A worker responds only for tools registered with it, so the dryer tool has to be declared on the agent and also registered with the worker.